Faster routine quotes with less room for human error were what customers of World Wide Technology saw once its sales operations team built Claude automations for quoting. Before, an advisor needed 20 to 30 minutes to assemble even a routine quote, and each manual step could let an error reach the customer. The advisors freed from that assembly work shifted more of their time to complex configurations, sellers and customers. These outcomes are reported in Anthropic's WWT case study.